Anthropic's guide "Building Effective AI Agents" walks through an illustrative single-agent research example in eight steps. In order, they are: (1) user query, (2) initial analysis, (3) skills in action, (4) task decomposition and planning, (5) parallel tool execution, (6) iterative analysis and refinement, (7) data synthesis and correlation, and (8) result generation. The scenario begins with an employee asking the agent to research remote work productivity tools that engineering teams are adopting and to look for correlations with internal productivity metrics.